**We have a BAA and we're on Legacy ZDR. How should we lay out organizations if we want Enterprise Frontier Safeguards too?**

With a Business Associate Agreement (BAA) and Legacy Zero Data Retention (ZDR), run Enterprise Frontier Safeguards (EFS, in beta) in a new Claude Platform organization. Talk to your Anthropic account team about that organization before accepting the terms.

Where protected health information (PHI) goes depends on your BAA:

- If your BAA coverage relies on Legacy ZDR, run PHI workloads in your Legacy ZDR workspace. Its organization must not have the no-PHI record, Anthropic's record that an organization doesn't process PHI.
- If your coverage doesn't rely on Legacy ZDR, run them in a separate organization with HIPAA readiness turned on.

The HIPAA Implementation Guide (https://trust.anthropic.com/resources) helps you check what your BAA covers.